Every Monday, wedding planner Amara asks an AI assistant to help organize her week, and every Monday she first types out her appointments from Google Calendar and pastes in client notes from Notion. Without that retyping, the advice she gets is generic.

What she is missing is a connection between the assistant and those two apps, and the Model Context Protocol (MCP) can enable one. MCP is an open-source standard for connecting AI applications to external systems. Through it, agents can access a user's Google Calendar and Notion, which lets them act as a more personalized AI assistant. Amara needs an AI application that supports MCP, as Claude and ChatGPT both do, connected to the two services over the protocol. The agent can then get her schedule and notes from the apps themselves when it helps plan the week.